The effort parameter's default on Claude Opus 4.8 was `high` as of the model's launch on May 28, 2026. A request to `claude-opus-4-8` that left effort unset therefore ran at that level. The default did not vary by where the model was used: it held across all surfaces, with the Messages API and Claude Code both named among them.